**Two exact hostnames or a wildcard? Our egress filter matches on names and supports both. Claude Enterprise MCP tunnel.**

Either works. With exact names, you allow each hostname that your deployment uses, including the tunnel client's `elm.relay.anthropic.com` and `maple.relay.anthropic.com`. Anthropic gives notice before adding a hostname, and you then update the filter. With the wildcard, you allow `*.relay.anthropic.com` in place of those two entries, and an added hostname needs no firewall change from you. The wildcard stands in only for the two tunnel client hostnames. Other destinations that your deployment uses, such as `api.anthropic.com` for the setup component, still need entries of their own.